**Which Bundle, and which kind of Slack target**

Attaching a Bundle to Slack through the Anthropic Terraform provider always means answering two questions. The first is which Bundle, given as a String identifier beginning with `capp_`. The second is what sort of target, given as the String "slack_channel" or "slack_workspace". Editing either answer later does not modify the attachment in place; the existing resource is destroyed and a new one is created. These two values are the required arguments `bundle_id` and `type` of the `anthropic_beta_claude_tag_bundle_target` resource.

```terraform
type      = "slack_workspace"
bundle_id = "capp_011CZkZjLP1cWxj5EtMmdgbq"
```